**Memory from local Cowork tasks**

Memory from local tasks, meaning Claude Cowork tasks that ran only on your computer, stays with those tasks in the new Claude experience that merges Cowork and chat. This differs from memory of chats, which Claude uses in the tasks it works on for you. The new experience is available on Pro, Max, and Ultra plans through a staged rollout, and on Team and Enterprise plans where Chat and Cowork unified is turned on.